A newly licensed associate, Priya, has been asked to show how a client's account stacks up against something comparable. She knows the holdings but cannot decide what a fair yardstick would be.

The `guided-benchmark-selection` skill, part of the BlackRock Advisor Center plugin for Claude, is meant for that decision. It helps choose a benchmark subject, the thing a portfolio is compared against, or confirm one that is already in mind. The skill applies when someone asks what benchmark fits, asks to compare a portfolio to a model or index, or asks to set a benchmark. Priya could start by asking which benchmark fits the account, and a senior colleague who already prefers a particular index could use the same skill to confirm that choice.